After an overnight agent job dies, an on-call engineer wants one log line that says why it stopped and what it spent. In the Python Claude Agent SDK, a run that ends with a terminal error result is raised as a `ResultError`, and the exception carries those details. The Claude Cookbook's scheduled repository reviewer catches it around `run_review`, the recipe's helper that runs one review:

```python
try:
    first = await run_review(
        repo=REPO_DIR,
        label="run-1",
        prompt=FIRST_PROMPT,
        schema=FIRST_REVIEW_SCHEMA,
        max_turns=FIRST_RUN_MAX_TURNS,
    )
except ResultError as exc:
    cost = (exc.data or {}).get("total_cost_usd")
    cost_str = f"{cost:.4f}" if isinstance(cost, (int, float)) else "n/a"
    print(
        f"REVIEW-CYCLE-INCOMPLETE stage=run-1 subtype={exc.subtype} "
        f"reason={exc.terminal_reason} cost_usd={cost_str}"
    )
    raise
```

The line records `exc.subtype` and `exc.terminal_reason`. The cost comes from `total_cost_usd` in `exc.data`; the `or {}` covers missing data, and a cost that isn't a number is logged as "n/a". The final `raise` lets the failure propagate after it has been logged.